**Tunnel OAuth configuration: the case it is for**

The **Tunnel OAuth configuration** is set in place of the standard connector steps in one situation on a Claude Enterprise MCP tunnel: the OAuth authorization server has a route on the tunnel but no split metadata. The question arises only when that authorization server is inside your network or its source-IP allowlist blocks Anthropic. If such a server has no route on the tunnel yet, the replacement procedure is different, namely setting up OAuth sign-in.